**The second project has its own copy of my config, right? So a bad edit can't hurt the original MCP tunnel project?**

It can. In a no-gap Docker Compose change for a Claude Enterprise MCP tunnel, the second Compose project is started from the same directory as the first, and both read the same files. The first project will load your edited files when it restarts, faulty edit included.

So when a check fails, whether on the new proxy, the new tunnel client or the tool-call test, there are two jobs. Remove the new project with `docker compose -p "${NEW:?}" down`, where `NEW` holds its name, and undo or correct the edit immediately instead of leaving it for later.